`source_type` is a read-only String attribute of the `anthropic_beta_rbac_group` resource in the Anthropic Terraform provider, and it records how the RBAC (role-based access control) Group was created. It has two available values. `"direct"` marks a group created directly, for example in the organization's admin settings. `"scim"` marks a group provisioned by the identity provider.